**Parallel extraction in the prospect-intake skill**

Claude for Financial Advisors is Anthropic's plugin of advisor workflows for Claude Cowork. Its prospect-intake skill turns the statements a prospective client hands over into usable documents, and Step 2 of the skill, "Clean the Files", divides that work between Claude and a set of subagents, which are helper agents that each handle one narrow job.

The skill instructs Claude to dispatch one `claude-for-financial-advisors:statement-extract` subagent for every file, and to issue all of those calls in one message so that the pile is read concurrently. Each `Agent(claude-for-financial-advisors:statement-extract)` call runs in the foreground, with `run_in_background: false`, so that every record comes back as its call's result inside the same turn.

A subagent receives only two inputs: one file path and the prospect's name. It returns that file's accounts as a normalized record. The record already carries data-quality flags, and its figures are already marked as either inferred or read directly off the file.

The skill gives its reason for working in parallel. Reading statements one after another is, in its words, "the slowest part of this skill", and it gets slower as the pile grows, which is exactly when the advisor is waiting longest.

One job is not delegated. Because each subagent sees a single file, it cannot tell that an account in file 3 is the same account as one in file 7. Detecting duplicates across the set and assembling the single consolidated view therefore remain with the main Claude session, which builds both from the subagents' records.